**Getting the stored archive of a Plugin version**

The content of a single Plugin version is available from the Claude API as a `.zip` archive, delivered exactly as it was stored. When the Plugin comes from a member's personal plugin marketplace, the download can be recorded on the Compliance API activity feed.

```http
GET /v1/organizations/plugins/{plugin_id}/versions/{version}/content
```

This `GET` request is the beta endpoint named Download Plugin Version Archive.